A test engineer's comparison sheet for four seal designs has one empty cell, because the wear test on the third design hasn't finished. A colleague suggests typing in a zero, or perhaps an average, so the totals can be calculated.

Step 1 of the `trade-study-report` skill in Claude for Manufacturing rejects both shortcuts. When it loads the matrix of criteria, weights, options and scores, it validates two things: that the weights sum to 100, and that every option is scored against every criterion. Any gap is reported rather than imputed, meaning it is not filled with a stand-in value. In the skill's words, "An unscored cell is a finding, not a zero," and filling it with a guess is the failure this step exists to prevent.

The missing wear score is therefore reported as a gap. Weights totaling 95 would fail the first check.